To see which members of a Claude Enterprise organization used which skills, break the results out per member by adding `group_by[]=user_id` to a beta Get Skill Usage request (`GET /v1/organizations/analytics/skills`). Each grouped row then identifies its member with a tagged value of the form `user_...`, carried in the `user_id` field. Requests that are ungrouped, or grouped only by `product` or `rbac_group_id`, return rows without that field.